**A browser click blocked despite an allow rule**

Darnell, a QA engineer, has Claude Code drive a web shop's checkout through a Playwright MCP server, an outside tool server connected to Claude Code. He works in auto mode and wrote a permission rule that allows the Playwright tools. One click was blocked anyway, and he assumed that he had mistyped the rule.

The rule may be fine. Claude Code 2.1.340 (December 8, 2026) changed auto mode to block browser and simulator actions from MCP servers, such as Playwright clicks, when its safety check flags them, even if a rule allows them. For these actions the safety check's flag wins over the allow rule, so rewriting the rule doesn't lift the block. The change concerns flagged actions in auto mode, and it covers a mobile developer's simulator actions from an MCP server in the same way.